A Claude Code authorization token is what you remove to log out of Claude Code only. Removing it leaves your Claude account signed in everywhere else. Logging out of all active sessions would also end the Claude Code sign-in, but that broader action signs out browsers, mobile devices and desktop applications as well, so token removal is the narrower choice.